**Bring 5-10 signed agreements**

Five to ten recently signed agreements let a contracts plugin see how a team's positions play out in real deals; more helps, and 20 shows a clearer pattern. The request follows roughly ten minutes of conversation about the team's playbook positions, escalation rules and pain points. This is how the Commercial Counsel plugin in Anthropic's claude-for-legal repository learns a team on first use, through its cold-start interview. The same command starts it and repeats it later:

```
/commercial-legal:cold-start-interview
```